**So we share a single agent across the team in Claude Managed Agents, and I'd love to experiment with different instructions and tools without touching everyone else's setup. Do I have to clone it?**

There's no need for a clone. When creating the session, pass `agent` in the form `{type: "agent_with_overrides", id, version?, ...}`. It can override the agent's `model`, `system`, `tools`, `mcp_servers` or `skills`, and the override applies to that session only. The `version` field is optional in this form.

```ts
const session = await client.beta.sessions.create({
  agent: {
    type: "agent_with_overrides",
    id: agent.id,
    system: "You review pull requests and explain each finding briefly.",
  },
  environment_id: environmentId,
});
```

This TypeScript call replaces the system prompt for one session. Your teammates' sessions keep using the shared agent's configuration.